The `model` option in the Claude Agent SDK chooses which model runs the session. The SDK embeds Claude Code's agent loop in a Python or TypeScript application, and in that loop Claude evaluates the prompt, calls tools, receives the results and repeats until the task is complete. `model` is distinct from `effort`, which sets how much reasoning Claude applies and which not all models support.